**Q: I'm fairly new to Claude Code plugins. One I tried came with an `.mcpb` file. When I uninstall the plugin, do the unpacked files stay on my disk?**

An `.mcpb` file is an MCP bundle, as is a `.dxt` file, and files get extracted from it. Claude Code 2.1.326 (November 16, 2026) changed plugin uninstall so that it also deleted the files extracted from the plugin's MCP bundles. One exception applies: if another plugin uses the same bundle, the extracted files are not deleted. So if your plugin was the only one using that `.mcpb` bundle, uninstalling it on that version removes the extracted files too. If you still see them afterwards, check whether another plugin uses the same bundle.